**We cut over to a cheaper Claude API setup. How do I prove the savings to finance without a misleading before/after?**

Confirm them in the usage and cost reports after cutover, and only if the traffic can be attributed to your workload. An API key shared with other workloads can make that impossible. Then keep the two periods comparable. Pull both from the same API and use the same bucket width, the time interval that each report row aggregates. Start and end each range on bucket boundaries. Finally, set `ending_at`, the end of the range, at or before a `data_refreshed_at` value you have already seen, so the range stays within data that has been refreshed.